**What does a concise Skill instruction actually look like?**

*Everyone says "keep your Agent Skill concise." Can I see a concrete case?*

Here is a PDF text extraction instruction for `SKILL.md`, the Skill's instruction file, using Python and weighing roughly 50 tokens:

````markdown
## Extract PDF text

Use pdfplumber for text extraction:

```python
import pdfplumber

with pdfplumber.open("file.pdf") as pdf:
    text = pdf.pages[0].extract_text()
```
````

A verbose version runs to about 150 tokens. It spells out that PDF means Portable Document Format, describes what such files contain, notes that extracting text needs a library, argues for pdfplumber over the many alternatives, and mentions installing it with pip. The short version assumes Claude already knows about PDFs and how libraries work, and it costs about a third as many tokens.